**`AgentCustomToolUse` arrived with permission `Allow`. Now what? (Claude Managed Agents, Rust)**

Run the tool yourself and report back, because custom tools in Managed Agents (beta) execute in your client. Pass `call.name` and `call.input`, a `serde_json::Value`, to your own function, then send its `String` output under the call's ID:

```rust
use anthropic::types::beta::sessions::events::{BetaManagedAgentsEventParams, EventSendParams};

let output: String = run_custom_tool(&call.name, &call.input);
let reply = BetaManagedAgentsEventParams::user_custom_tool_result(&call.id, output);
client.beta().sessions().events()
    .send(EventSendParams::builder().session_id(&session.id).events([reply]).build())
    .await?;
```

`run_custom_tool` is yours to write, and `cargo add serde_json` supplies the input type. Running at once applies only when `evaluated_permission` is `Allow` and the call has no result yet. Move slow tools into `tokio::spawn` so the loop keeps reading.